**Claude Approvals: order of steps for turning it off**

Claude Approvals, the GitHub pull request check that reports who still has to approve, is turned off in four steps, in this order:

1. Check how GitHub treats stale approvals.
2. Stop requiring the **Claude Approvals** check in GitHub.
3. Turn Approvals off at the scope you want: one repository, a GitHub organization, or the whole Claude organization.
4. Dismiss Claude's approving reviews on open pull requests.

Suspend or uninstall the Claude GitHub App, or unlink your GitHub organization, only after Approvals is off.